The Microsoft 365 connector, used with a work or school account, lets Claude search documents in any SharePoint site or shared drive that the user has permission to access. That covers team sites, communication sites, document libraries, and shared OneDrive folders. Claude can also open files stored in the user's OneDrive and analyze them with no manual upload, consolidate information from scattered file locations, and analyze trends across multiple documents.